In the Anthropic Java SDK, the class `WebSearchTool20260318` adds web search to a Claude request. It lives in `com.anthropic.models.messages` and is used on `client.messages()`, the non-beta endpoint. This variant brings dynamic filtering, which is available on Claude 4.6 and later models, with Fable and Mythos counted among them.

```java
import com.anthropic.models.messages.WebSearchTool20260318;
```

Three cases call for the other class, `WebSearchTool20250305`: a model older than Claude 4.6, a deployment on Vertex, and a Foundry deployment that is hosted on Azure.